Courses that count toward a personal Claude account in Claude Academy stay out of view of every organization, including the learner's employer. That changes only through the learner's own actions: moving a course into the company's Claude organization, or being signed in with that organization when enrolling or when importing history from the old Skilljar course site. Those actions are the only routes by which an employer comes to see Academy data.